A bakery's order-confirmation writer reads its Claude API settings from a config file. After a typo in two keys, the Go program built requests with neither a model nor a token limit, and nothing in the client complained.

The Anthropic Go SDK doesn't check that required body or query fields are set, and the two forgotten `MessageNewParams` fields behave differently. `Model` is a string enum tagged `omitzero`, so its zero value is left out of the request even though the field is required. `MaxTokens`, when unset, is sent as `0`. The Claude API can accept that value and return no output.

Setting both explicitly avoids each problem:

```go
message, err := client.Messages.New(context.TODO(), anthropic.MessageNewParams{
	Model:     anthropic.ModelClaudeOpus5_6,
	MaxTokens: 1024,
	Messages: []anthropic.MessageParam{
		anthropic.NewUserMessage(anthropic.NewTextBlock("Confirm an order of 12 croissants")),
	},
})
```